Claude Security, the Anthropic product that scans a codebase, validates findings and generates targeted patches, was described as "in public beta for Claude Enterprise customers" on the page for Anthropic's webinar "Claude Security: Putting Claude to Work for Defenders". That wording gave both the product's release stage, public beta, and the group it was offered to, customers of Claude Enterprise, as of the time the webinar page was written.